The Voluum plugin for Claude, which links Claude to the Voluum performance-marketing tracking and analytics platform, signs in with the user's own Voluum OAuth login. Its Claude marketplace listing states that it then acts on the user's behalf against the live Voluum API. Actions taken through the plugin therefore run under the user's Voluum login and reach the live service.